A month that the owner finished last week should not go through the full close again. If it is reconciled, free of open flagged items and has its packet, Claude is instructed just to confirm that it still reconciles and that nothing was posted afterward. Open periods are closed through month-end-prep, with its Step 6 sign-off gate in force, and a mixed period is split: close what is open, verify the remainder. This three-way check is part of the tax-prep skill in Anthropic's small-business plugin.